The Benevity connector gives Claude access to Benevity's database of verified nonprofits, and an individual user on a paid Claude plan enables it as follows:

1. Go to Settings > Connectors.
2. Select Browse connectors.
3. Find and select Benevity.
4. Follow the instructions to enable it.

The process does not call for a Benevity account or any authentication.